Before `handle_item()` can service a work item in a self-hosted Claude Managed Agents environment, something else must have claimed that item from Anthropic's work queue, because this `EnvironmentWorker` method has no ability to claim. Reaching for `run_one()` will not fill the gap, as the Anthropic SDK class offers no method by that name. Claiming is done in one of two places: the always-on loop `.run()`, or the mid-level poller.